If a person's Microsoft 365 account cannot open a given SharePoint document, Claude cannot open it for them either, and a file that the account cannot edit stays equally out of Claude's reach. The reason is that Claude works on the person's behalf, within the read and change permissions their account already holds. This arrangement is called delegated access, and all access through the Microsoft 365 connector for Claude works this way.